**Four wrong assumptions about search under CMEK on Claude Enterprise**

A customer-managed encryption key (CMEK) lets a Claude Enterprise organization encrypt its data with its own key. Search follows separate rules, and these four assumptions get them wrong.

**"Revoking our key locks every search index."** It doesn't lock the older one. Anything indexed before your key took effect remains under Anthropic's key until that content is updated or deleted, and revocation leaves that index unlocked. A chat or project file that is updated after the key takes effect is indexed under your key.

**"The side menu search on my phone is covered by our key."** The search panel in the side menu of the Claude mobile apps is one of the boxes that look up items by name. It sends what you type in the request URL, so those terms might be recorded in logs outside your key.

**"Search can find a phrase from last night's scheduled task."** It can't when the task ran in the cloud. A cloud run of a scheduled task counts as a Cowork session in the cloud, and those sessions aren't indexed. Search can match the title but not the content of the run.

**"Everything added since key setup is searchable."** That depends on when you added the key. For an organization that added its key before December 10, 2026, content added from key setup up to that date might be absent from results. The absence lasts until the content is next updated.